Priya maintains a shared HTTP wrapper that several teams use for their cloud calls. One team asks her to add a helper that lists the threads of an agent session on Amazon Bedrock, and she needs to know which Anthropic-specific lines to attach to the request and what values to put in them.

List Session Threads, in Claude's beta Managed Agents API on Amazon Bedrock, accepts two optional headers. `anthropic-version` is a string, and `anthropic-beta` is an array of `AnthropicBeta` values. The endpoint's example request sends both, with these values:

```
anthropic-version: 2026-10-21
anthropic-beta: managed-agents-2026-04-01
```

Priya sets these on her helper's `GET /anthropic/v1/sessions/{session_id}/threads` call. The example also authenticates with AWS SigV4 signing and an `x-amz-security-token` header, which her wrapper adds separately from these two.